**`[]anthropic.TextBlockParam` as the body of a search result**

`[]anthropic.TextBlockParam` is the type that the Anthropic Go SDK uses for `Content` on `anthropic.SearchResultBlockParam`, the struct behind the Claude API's `search_result` block. This field carries the passage that the developer retrieved. Every element of the slice has a `Text` field, and the words of the passage are written there, as in `{Text: "Send the API key in the Authorization header."}`.

```go
body := []anthropic.TextBlockParam{
    {Text: "Send the API key in the Authorization header."},
}

result := &anthropic.SearchResultBlockParam{
    Source:    "https://docs.example.com/auth",
    Title:     "Authentication",
    Content:   body,
    Citations: anthropic.CitationsConfigParam{Enabled: anthropic.Bool(true)},
}
```